Forwarding app lifecycle events to the SDK is a requirement for iOS apps built on the Zoom Contact Center SDK, as stated in the hard guardrails of the Zoom plugin's `contact-center/ios` skill in `anthropics/knowledge-work-plugins`. Four calls are named, one each for becoming active, entering the background, resigning active status and terminating. The skill writes them as follows, including its spelling of "Backgroud":

```
appDidBecomeActive
appDidEnterBackgroud
appWillResignActive
appWillTerminate
```